**Is there a Claude plugin that helps me look things up in ThoughtSpot's developer docs?**

Yes. ThoughtSpot Spottercode is a plugin listed in the Claude marketplace, and its subject is ThoughtSpot developer documentation. With it you can search three kinds of material: the Visual Embed SDK, the REST API v2 and the developer guides. The listing sums the plugin up in one line: "ThoughtSpot developer documentation — search Visual Embed SDK, REST API v2, and developer guides". You will find the listing at claude.com/marketplace/plugins/thoughtspot-spottercode, where an "Add to Claude" link is offered.